For her sister's wedding, an accountant named Priya has recorded herself singing and has a separate instrumental track. She would like to ask Claude to put the two together and balance the volumes, and she wonders what she will get back at the end.

With the Song Generator plugin from MegaScenes, this request matches its skill, `vocal-accompaniment-megascenes`. A skill gives Claude instructions for a particular kind of task, and this one reads: "Use when the person wants to mix their own voice recording with accompaniment audio and adjust levels: create the finished file with MegaScenes and give them its file link."

The skill thus tells Claude to do two things for Priya: create the finished file with MegaScenes, then hand her the link to that file. It depends on her supplying her own recording, because Song Generator does not create speech or music from a prompt.